**Entity Management events need a "managed entity." For a Claude attestation update, is that the admin who made it?**

It isn't the admin. When you map an `org_security_control_attestation_updated` activity from the Compliance API to the OCSF (Open Cybersecurity Schema Framework) 1.6.0 Entity Management class (3004), the managed entity is the organization's attestation for a security control. The person belongs in the actor attributes. Two constants describe the entity: `entity.type_id` is `99` (Other) and `entity.type` is `Security control attestation`. Its identifier, `entity.uid`, is the activity's `control` value, copied unchanged:

```json
"entity": {
  "type_id": 99,
  "type": "Security control attestation",
  "uid": "mdm_chat_required_organization"
}
```